In a beginner reading app, learners answer questions about short passages, and the developer searches the passage for matching words to show the relevant sentence. Repeated words break the search.

The citations feature of the Claude API returns the location directly. For a plain text document, a text block's `citations` list holds entries of type `char_location`. Given the document "The grass is green. The sky is blue.", the second sentence is cited like this:

```json
{
  "type": "char_location",
  "cited_text": "The sky is blue.",
  "document_index": 0,
  "document_title": "My Document",
  "start_char_index": 20,
  "end_char_index": 36
}
```

The first sentence, "The grass is green. " with its trailing space, runs from 0 to 20. Character indices start at 0 and the end is exclusive. `document_index` and `document_title` identify which document is meant, and `cited_text` holds the passage itself.